The IPGeolocation.io MCP Server is the official MCP server from ipgeolocation.io. It is listed as a plugin in the Claude marketplace on claude.com, and its listing carries an "Add to Claude" link for adding it to Claude. The listing describes the server as covering IP geolocation, IP security, abuse contacts, ASN, timezone, astronomy, and user-agent parsing.